Late in her shift, Yuki, a frontline agent for an online booking platform, receives an email from a stranger describing a flaw that lets someone into other people's accounts. Her usual routine is to pass hard tickets to a senior colleague, who won't be in until morning.

She should not wait. Under the customer-escalation skill in Anthropic's customer-support plugin, the Any → Security path lets any support tier go directly to the security team. Its note reads: "Security escalations bypass normal tier progression — escalate immediately regardless of your level".

The path covers potential data exposure, unauthorized access, a vulnerability report or a compliance concern, and Yuki's email is a vulnerability report. Her escalation should state what was observed, who or what is potentially affected, which immediate containment steps have been taken, and an assessment of urgency.